The Raw Data Pipe, the Zoom Video SDK path in which a Windows app receives YUV420 frames and renders them itself, has four disadvantages according to the Windows Video SDK guide of the partner-built Zoom plugin in Anthropic's knowledge-work-plugins repository. It is CPU intensive, and YUV conversion can cause frame drops. Manual rendering may show tearing artifacts. There is more code to maintain. Its performance is slower than that of the Canvas API, in which the SDK draws to the window.